**My Node agent kicks off four-minute test runs through the Claude Messages API. What goes where in the TypeScript SDK so I can reply now and send the outcome later?**

That pattern is async tools, and it touches three places:

```typescript
const client = new Anthropic({ maxRetries: 10 });

const tools: Anthropic.ToolUnion[] = [
  { type: "wait_20261101", name: "wait", max_wait_seconds: 600 },
];
```

The third is your immediate reply to the slow call: an `Anthropic.ToolResultBlockParam` with `status: "running"`. A second `tool_result` for the same call follows once the tests finish.

Ten retries help the loop survive a short API overload while a call is in progress. Claude calls the wait tool when it has nothing else to do or say until a result arrives, and your application answers that call. Leave `is_error` off any block that carries `status`.